**Q: Where in the Claude admin settings do I see who's using our company domain?**

Open the Organization and access section in Claude at claude.ai/admin-settings/organization, find the Domains section, and click "Domain memberships." It shows information about your verified domains and their usage across Claude organizations, and you can review it there or download the details in CSV or JSON format. The view is useful before you enable single sign-on (SSO), since it lets you see the existing Claude and Console accounts associated with your verified domain. Claude Console offers the same option in its Identity and access section.